A hackathon at Mei-Ling's company has ended, and a dozen temporary workspaces remain in the Anthropic organization. She writes a cleanup loop that calls `client.beta.organization.workspaces.delete(...)` and finds that the method does not exist.

The Anthropic TypeScript SDK gives the beta `client.beta.organization.workspaces` resource five methods: `create`, `retrieve`, `update`, `list` and `archive`. Delete is not among them. The method for her cleanup is `archive`, which takes the workspace ID, sends a POST to /v1/organizations/workspaces/{workspace_id}/archive and returns a `BetaWorkspace`.

```ts
// client: the SDK client; params: the request parameters
for (const workspaceID of hackathonWorkspaceIDs) {
  await client.beta.organization.workspaces.archive(workspaceID, { ...params });
}
```

Mei-Ling replaces the call in her loop with `archive`. If she does not have the IDs at hand, `client.beta.organization.workspaces.list({ ...params })` returns the workspaces as a `BetaWorkspacesPage`.